**When repository events can't start a task that opens project threads**

Kofi, a technical writer, has a saved cloud job that drafts documentation updates. Every time it runs, it opens a new thread in his project. He would like it to start whenever the engineers publish a release on GitHub, and he can't get that to work.

This is a limit of Claude Code cloud scheduled tasks (formerly routines, in research preview). If each run of a task opens a new project thread, GitHub events can't start that task.

Two other triggers remain open to him. A schedule trigger runs the task on a recurring cadence, such as daily, or once at a set future time. An API trigger gives the task its own HTTP endpoint, so the team's release script can start it with a POST carrying the task's bearer token. Kofi adds either one in the **Trigger** row of the task's edit dialog at claude.ai/code/routines.